**Briefing: the antibody blind spot in the Binder Gauntlet PD-L1 screen**

*What happened.* In the back-tests for the Binder Gauntlet binder-design skill (Anthropic's life-sciences repository), a screen averaging ipSAE interface confidence from fast ESMFold2, full ESMFold2 and Protenix failed to recognise three real PD-L1 binders. Atezolizumab's variable region (Fv) scored 0.05 and 0.07 in its two single-chain orientations, durvalumab's 0.08 and 0.01, and the single-domain antibody KN035 scored 0.10. The first two come from marketed antibodies; KN035 is the PD-L1-binding domain of envafolimab, which is approved in China.

*Likely cause.* The authors say these look like docking misses rather than folding misses. In fast ESMFold2, the missed Fvs had binder pLDDT (chain confidence) of 0.86–0.89, close to the 0.89–0.91 of the recognised Fvs, although that chain average is dominated by framework β-sheet and is silent about the loops. KN035 was lower, at 0.77–0.79, and 0.50–0.64 on Protenix. The failure was in placing them on PD-L1: best-seed ipTM, a second predicted-interface score, ran 0.19–0.69 across programs, and ipSAE never rose above 0.28.

*Interpretation.* The back-tests treat this as a weakness of the screen at antibody-loop interfaces and say it is not news about the antibodies. It is patchy: avelumab and BMS-936559 were built the same way, from database entries of the same period, and both were found. Nothing at sequence level in the test explains which Fvs succeed.

*A complication.* Every binder tested has a public PD-L1 co-crystal structure, and structure predictors are trained on that public database, so some complexes may be partly recalled. Recall did not save atezolizumab, durvalumab or KN035, but it may have flattered the binders that were found.